**A matching telemetry destination is not always enabled**

Seeing a telemetry destination in workspace-filtered results from the Claude API does not prove that its state is `enabled`. A destination can be in either of two states and still be returned, provided it covers a requested workspace. Code that needs only enabled destinations should check `state.type` on each result. This behavior belongs to the `workspace_ids[]` query parameter of List Telemetry Destinations, `GET /v1/organizations/telemetry_destinations`.